`anthropic.Anthropic()` with default settings retries a request 2 times in the Anthropic Python SDK. That count is too low for async tools on the Claude Messages API, where slow calls run in the background between requests. A short API overload could use up both retries and end the loop with a call still running. Anthropic's example loop builds its client with a higher number:

```python
import anthropic

client = anthropic.Anthropic(max_retries=10)
```

The 10 retries usually take under a minute, or longer if the API says how long to wait.